A vice president at an investment bank keeps sending spreadsheets back to analysts over bad links and faulty logic. Each round costs time on a live deal, and he wants those mistakes caught before the file reaches him.

Customers of Crunched, an AI Excel analyst built on Claude, use its error-check for this purpose. Crunched analyzes models of any size for linking mistakes, logical flaws and methodology errors specific to finance. It sits as a review layer between analysts and VPs and handles the first-pass model review. Anthropic's case study says this saves iteration cycles, reduces embarrassing moments for analysts and gives VPs higher confidence in the work they receive. For one investment banking team, first-pass reviews that typically required VP oversight took minutes, according to the case study.